Tomás, new to his team's mobile app, has been asked to make changes to the iOS folder need two sign-offs. He opens `.claude/approvals.yml`, the Claude Approvals policy file that says who has to approve a pull request, and wonders how little he can write.

Every rule needs three things. `purpose` is one line of text saying why the rule exists. `paths` is a list of patterns for the changed files that the rule matches. The rule also needs at least one of `verdict`, `advisory`, and `findings`. A `verdict` sets what Claude does and who has to approve, `advisory` lists classifiers to run without making a rule depend on their answers, and `findings` sets who may close a classifier's finding.

```yaml
# under rules
  - purpose: "An iOS change takes two people."
    paths: ["ios/**"]
    verdict: { claude: comments, seats: 2 }
```

The purpose and each pattern go in double quotes.